**Q: I'm new to curl. The Claude Enterprise cost report call uses `-d`, which I thought meant a request body, but the endpoint is a GET. What's going on, and what do I get back with only a start date?**

The `-G` flag makes curl send the `-d` value as a query parameter on a GET request:

```bash
curl -G https://api.anthropic.com/v1/organizations/analytics/cost_report \
    -H 'anthropic-version: 2026-10-21' \
    -H "Authorization: Bearer $ANTHROPIC_API_KEY" \
    -d 'starting_at=2026-09-01T00:00:00Z'
```

Here `starting_at`, the inclusive start of the range, is a timezone-aware RFC 3339 timestamp. It is the only parameter set, so `bucket_width` defaults to `1d` and no `group_by[]` grouping applies, giving one total per daily bucket. This legacy endpoint needs a Claude Enterprise plan and a key with the `read:analytics` scope. New integrations should use `GET /v1/organizations/analytics/cost`.